A monitoring and evaluation manager at a health nonprofit holds far more service data than her one analyst can examine. Each new question about who is being missed takes over a week to answer.

A testimonial on Anthropic's Claude for Nonprofits page speaks to this. The nonprofit quoted there said, "Claude gives us in half an hour what once took an analyst ten days, finding the needles in our haystack of data." Its example was finding where women are having to cross borders to access care. The organization said these insights reveal unmet need and help it bring high-quality, life-changing care closer to the women who need it most. The comparison of half an hour with ten days is that nonprofit's account of its own work with Claude.